The greeting "Hello!" can reach a client of the Claude Messages API as two streamed fragments, `"Hello"` and `"!"`. They extend a block that was announced empty by `{"type": "content_block_start", "index": 0, "content_block": {"type": "text", "text": ""}}`, and the block is finished when `{"type": "content_block_stop", "index": 0}` arrives. The fragments in between are carried by `content_block_delta` events whose delta type is `text_delta`.